**How deep and how long can a skill's file path be?**

Ten segments and 400 bytes are the maximum, counting the skill's folder, when the skill is served over MCP and scanned by Anthropic. For a skill in the folder `pdf`, the path `pdf/templates/form.md` uses three segments. Names should be built from letters, digits, `.`, `-` and `_`. Developers of directory connectors for Claude, and of custom connectors used in Enterprise organizations with security scanning on, find this rule under paths in the limits on scanned skills.